**Q: We use strict cookies and reset the session at login. After Continue with Claude, our server has forgotten the pending request from Claude. Related?**

Likely, and both practices are worth checking. During sign-up from your connector (part of the Signing in with Claude beta), your server still needs Claude's authorization request when the person returns to it. If the request is gone and your session cookie is `SameSite=Strict`, change it to `SameSite=Lax`. Separately, if your server resets the session at login, carry Claude's request over to the new session instead of discarding it with the old one. Since your setup does both, apply both fixes, then run the sign-up test again.